**The `memory_store_id` path parameter**

`memory_store_id` is the only path parameter of Delete a Memory Store, a beta endpoint of the Claude API on Amazon Bedrock. It is a string holding the ID of the memory store to delete, and such IDs have the form `memstore_...`. The value fills the last segment of the route:

```
DELETE /anthropic/v1/memory_stores/{memory_store_id}
```

Whichever store this parameter names is deleted permanently, so the value should be verified first.